The NIH/FDA clinical protocol template in the clinical-trial-protocol skill (Anthropic's anthropics/healthcare repository) adopts the FDA definitions of adverse event (AE) and serious adverse event (SAE). Its stated reason is that it is written for phase 2 or 3 studies under an Investigational New Drug (IND) or Investigational Device Exemption (IDE) application. For the AE definition it notes alternatives that may be more appropriate for some studies: the OHRP Guidance on Reviewing and Reporting Unanticipated Problems Involving Risks to Subjects or Others and Adverse Events, or the ICH GCP (Good Clinical Practice) definition.